**Context windows under 1M tokens in Claude Cowork**

Not every model gets a million tokens of context in Claude Cowork. For Pro, Max, Ultra, Team and Enterprise users, the smallest listed size is 200K tokens, shared by Haiku 4.5, Claude Sonnet 4.6 and Claude Opus 4.6. The latter two hold 500K in Claude chat, so switching to Claude Cowork shrinks their context window. One step up, the 500K token size in Claude Cowork belongs to Claude Haiku 5.5.